Arjun has hand-written connection code between his Claude application and his team's document store. A colleague suggested that he learn the open standard for this kind of link, and he wants to understand both the side that offers capabilities and the side that uses them.

The "Model Context Protocol" (MCP) module of the Claude Academy course "Claude with Google Cloud's Vertex AI" suits him. It introduces MCP, then covers MCP clients, project setup, defining tools with MCP, the server inspector and implementing a client. Next come defining resources, accessing resources, defining prompts and using prompts in the client. The module ends with an MCP review and the "Quiz on Model Context Protocol", a 5-minute quiz that is the seventh of the course's nine quizzes. Arjun can take the review just before the quiz; the next lesson afterward is "Agents and workflows".